Prompt efficiency is the ticket routing criterion to use when minimizing token count is crucial. It assesses how well Claude performs with minimal context. To measure it, record routing accuracy while varying the amount of context that Claude receives. The benchmark is at least 90 percent accuracy when the input consists of just the ticket title and a brief description.